Residents of an apartment building ask a Claude assistant whether the laundry room has free machines. For testing, the developer stores only each question and final answer, which hides the lookup in between.

The claude-api skill's eval report reads whole conversations from trace files at `traces/<id>_rep<k>.json`. A trace is a JSON list of turns in conversation order, each with a `role` and its text in `content`. With one tool use, the roles run `system`, `user`, `tool_call`, `tool_result`, `assistant`:

```json
[
  {"role": "system", "content": "You help residents with laundry."},
  {"role": "user", "content": "Any dryers free?"},
  {"role": "tool_call", "name": "check_machines",
   "content": "{\n  \"type\": \"dryer\"\n}"},
  {"role": "tool_result", "content": "{\"free\": 2}"},
  {"role": "assistant", "content": "Two dryers are free."}
]
```

Those five are the only allowed `role` values, and each tool call and tool result gets a turn of its own.